A DevOps engineer at a fintech scale-up is writing the firewall change request for Claude Desktop on third-party (3P). The company chose Claude Platform on AWS as its inference provider, staff will authenticate with AWS profiles, and the reviewer wants a purpose beside each hostname.

The request lists these hosts:

| Host | Purpose |
| - | - |
| `aws-external-anthropic.<region>.api.aws` | Model inference and the model list |
| `sts.amazonaws.com`, `sts.<region>.amazonaws.com` | Temporary AWS credentials |
| `oidc.<sso-region>.amazonaws.com`, `portal.sso.<sso-region>.amazonaws.com` | IAM Identity Center sign-in |

The last two rows apply to AWS sign-in and AWS profiles only, so they belong in this company's request. The engineer fills in the placeholders separately: `<sso-region>` is the region where IAM Identity Center is turned on, and it can differ from the workspace's region. For IAM Identity Center sign-in, the browser also has to reach the AWS access portal and any external identity provider.